**Restricting which client addresses a gateway answers**

No client address is turned away when the server runs from the minimal quickstart file, which holds just `listen`, `oidc`, `session`, `store`, `upstreams` and `auto_include_builtin_models`. Operators who want only certain addresses served need one more setting in `gateway.yaml`. For Claude apps gateway, the service between Claude Code clients and a model provider, that setting is named `access_control`.